**Q: Does the HIPAA configuration still apply if Claude Code sessions go through an LLM gateway? I assumed a few managed settings would take care of it.**

No. A Claude Code session routed through an LLM gateway, the product that forwards developers' requests to your model provider, isn't eligible for the HIPAA configuration. As an administrator, you can still restrict features for those sessions with keys in the managed settings file, which you push to developer machines through MDM, registry policy, or configuration management. Those keys have two limits. Setting them doesn't make a gateway session eligible for the HIPAA configuration, and they don't cover everything that the configuration changes, so they aren't an equivalent replacement.